**The address book query in tres-import-contacts**

For imports of 50 or more rows, the tres-import-contacts skill in the TRES Finance plugin for Claude Code fetches existing contacts with this GraphQL query:

```graphql
query AddressBook($limit: Int, $offset: Int) {
  customAccountNameLabel(limit: $limit, offset: $offset) {
    results {
      originalIdentifier
      labelValue
      tags
    }
    totalCount
  }
}
```

It pages through the results 500 at a time and builds a lookup dictionary keyed by `originalIdentifier.lower()`. Before proceeding, Claude reports new contacts versus updates, and if there are updates it lists a few as old name → new name so the user can sanity-check them.